"Claude" on its own comes with a condition in the branding guidelines for Claude Managed Agents (beta). Partners may use the plain name when it sits within a menu that is already labeled "Agents". The guidelines also allow "Claude Agent", which is the preferred form for dropdown menus. Using either label is a choice, since Claude branding is optional for partners.